Kwame, who came to programming from teaching, explains things at length. In his contribution to the Anthropic SDK for Python, an internal helper carries six lines of explanation, and several lines of code have a note above them repeating what the line does. He asks how much of this will survive review.

`REVIEW.md` in anthropics/anthropic-sdk-python lists among the findings to report as Important "A comment that restates the code, or that runs past three lines on a symbol that is not public".

That item holds two separate tests. A comment that restates the code is reported whatever its length, so his line-by-line notes should go. The three-line limit applies to symbols that are not public, which includes his internal helper, so its six lines need cutting to three or fewer.